**Troubleshooting the legal briefing workflow in Claude Cowork**

These entries cover the workflow built on the Legal plugin's `/brief` skill, which writes cited briefs from your past reviews and decisions.

**Cowork isn't visible.** Start a new conversation in Claude and follow the same steps: set up `/brief`, schedule the morning brief, run cited briefs on questions, and use connectors to reply.

**Earlier briefs are hard to find.** Give them a home. In the chat bar, select a location that Claude can read, edit, and save to, either a project or a working folder in the desktop app. Each brief then lands there.

**A scheduled task can't reach a local folder.** A task that uses a folder on your computer needs the computer on and awake, with the Claude desktop app open, so that Claude can access it.

**It's unclear where scheduled tasks are created.** Either ask Claude to set one up, or open **Scheduled** in the sidebar and add a new one.

**The customized skill may be getting things wrong.** Try it on a question you can already answer. Compare the citations with what you know, then tell Claude to correct whatever it missed.

**Claude asks for approval before updating a ticket.** That is expected in Manual mode, where Claude asks before it sends or changes anything. This applies to work done through messaging connectors (Gmail, Slack) and task-tracker connectors (Jira, Linear, Asana).

**Claude changed something without asking in Manual mode.** Check whether that tool is set to Always allow, which is the exception to asking first.